`/background` and `/fork` are the two Claude Code commands that move work from the session you're in to the background. `/background` sends the current conversation itself there and frees your terminal. `/fork` sends a copy, so you keep working where you are. Background sessions are full conversations that run without a terminal attached, and you manage them in agent view (research preview, opened with `claude agents`).